# Troubleshooting Zoom REST API Paths: Error 4700 and Slashes in UUIDs

Two path mistakes described in the Zoom Plugin's API Architecture reference can be checked before anything else when a Zoom REST call misbehaves.

**Seeing the failure.** The reference's Node.js `getZoomClient` example surfaces failed responses through its `request` method, which calls either `${tokenData.api_url}/v2` or, when the token response has no `api_url`, `https://api.zoom.us/v2`:

```javascript
async request(method, path, body = null) {
  const res = await fetch(`${this.baseUrl}${path}`, {
    method,
    headers: {
      'Authorization': `Bearer ${this.accessToken}`,
      'Content-Type': 'application/json'
    },
    body: body ? JSON.stringify(body) : undefined
  });
  if (!res.ok) {
    const err = await res.json();
    throw new Error(`Zoom API ${res.status}: ${err.message}`);
  }
  return res.json();
}
```

Any response that is not OK becomes an error containing the HTTP status and Zoom's `message`.

**Check 1: a `userId` sent with a user-level token.** The symptom is error code 4700 with the message "Invalid access token, does not contain scopes." In Zoom paths, the keyword `me` substitutes for `userId` or `accountId`, and user-level OAuth apps are required to use it, where it resolves to the authenticated user. Supplying a `userId` instead causes the invalid token error. The remedy is to swap the ID for `me`, as in `GET /v2/users/me/meetings`.

**Check 2: a meeting UUID encoded only once.** A UUID identifies one instance of a meeting. If it starts with `/` or has `//` inside it, the path needs it double URL-encoded; other UUIDs need a single encoding. With `/abcABC123==`, a path containing `%2FabcABC123%3D%3D` has been encoded once, and the correct form is `%252FabcABC123%253D%253D`.